`vaults.get` and `vaults.list` divide the read access to vaults on Claude Models on Google Cloud (Anthropic managed), and `roles/claude.viewer` holds both IAM permissions. `vaults.list` covers `GET /v1/vaults`, which lists all vaults. `vaults.get` covers reading one vault with `GET /v1/vaults/{vault_id}`, listing that vault's credentials and reading an individual credential. None of these reads reveals a secret, since the platform never returns the secret fields of a credential.